A kitchen remodeler notices that one of his biggest past clients has gone silent, and he is inclined to email a coupon because it is quick.

For this kind of case, the review-reputation skill in Anthropic's Small Business plugin tells Claude to say plainly when a call from the owner beats a coupon for winning a customer back. The skill's gotchas file gives the reason with a figure: "an email to someone who spent USD 9,000 reads as a mailing list." A call from the owner is one of three options Claude asks about before drafting any win-back message, alongside an offer and a plain note. Claude drafts only inside the remodeler's answer, but it is also told to state directly when the call is the better choice.